**What an unqualified "ZDR" means in Claude documentation**

A developer reading about a Claude API feature may find the bare abbreviation "ZDR" (zero data retention) with no prefix. Anywhere other than the Enterprise Frontier Safeguards guide, that abbreviation stands for Legacy ZDR. The convention holds during the rollout of another arrangement with a similar name, so such a statement should not be taken as describing it. That other arrangement is Enterprise Frontier Safeguards, or EFS ZDR, which is still a beta offering.